Owner access is a beta setting in Claude Enterprise that grants a custom role an Owner's admin permissions, and it has an upper limit. It does not cover what only the Primary Owner can do. Someone who gets admin access through this setting has the permissions of an Owner, while the actions reserved for the Primary Owner stay outside their reach.